**Q: I'm leaving Claude Code running on a work task while I'm away from my desk. I assumed bypass permissions is the mode for that. Right?**

Use auto mode instead. An unattended Claude Code run at work should stay in auto mode, not bypass permissions. The reason is the classifier: in auto mode it still reviews most of Claude's actions for danger, and that safety net is worth keeping when nobody is watching the session.

Be clear about the limits of that protection. The classifier reviews most actions, not all of them, and it only flags dangerous ones. It does not check whether the code Claude wrote is correct. You still need to verify the result when you return, starting with the diff of what changed.